**What counts as a helper in the Anthropic SDK for Rust**

Public code that is written by hand on top of a generated client needs a name before design rules can refer to it. Anthropic's contributor guide for the Rust SDK calls such code a "helper". That definition opens a set of language-independent rules about client library design, which appear in the CLAUDE.md file of the anthropic-sdk-rust repository under the title "Rules every client library shares".